**Archive Workspace on Google Cloud (Anthropic managed)**

Archive Workspace on Google Cloud, Anthropic managed, is called on the host `claude.googleapis.com`. The usual `/v1/organizations/workspaces/$WORKSPACE_ID/archive` path follows a prefix that names the project and ends in `locations/global/claudeOrganization/invoke`. Authentication uses a Bearer token printed by `gcloud auth application-default print-access-token`, and the POST has no body.

```bash
curl https://claude.googleapis.com/v1/projects/$ANTHROPIC_GOOGLE_CLOUD_PROJECT/locations/global/claudeOrganization/invoke/v1/organizations/workspaces/$WORKSPACE_ID/archive \
    -X POST \
    -H 'Content-Length: 0' \
    -H 'anthropic-version: 2026-10-21' \
    -H "Authorization: Bearer $(gcloud auth application-default print-access-token)"
```